Analysts at a market research firm have Claude build reports on a remote server and in WSL, then save results to their laptops. Their administrator, Ingrid, wants one setting that decides what can be saved.

Claude Desktop's `remoteFileDownloads` key chooses which files users can download to their device from an SSH host and from a Code session in WSL. Its values are `limited` (certain document, image, and text files under size caps), `all` (any size, any type that Claude Desktop doesn't refuse), and `none` (no files).

Ingrid delivers configuration from a bootstrap server, so the key goes inside the response's `codeSurface` object:

```json
{
  "codeSurface": {
    "remoteFileDownloads": "limited"
  }
}
```

The key requires Claude Desktop 5.1231.0 or later. Earlier versions don't read the value and offer at most what `limited` allows, so `none` or `all` has no effect on laptops that haven't updated.